**Q: I'm new to Spotify Confidence and keep switching over to my browser to read up on how to wire in the SDK. If I use the Confidence plugin for Claude Code, can I look that stuff up from where I'm already working?**

Yes. The Confidence plugin for Claude Code lets you search Confidence documentation and SDK integration guides without leaving your workflow. Its listing in the Claude plugin marketplace describes this search alongside the plugin's feature flag tools, which create, list, update, resolve, target and archive flags through MCP servers connected to the Confidence platform. So both the general Confidence docs and the guides for integrating an SDK can be searched from Claude Code.